`claude_artifact_sent_to_partner`, the Compliance API activity for a Claude artifact export sent to a partner application (listed by `GET /v1/compliance/activities`), describes the export with four fields. `claude_artifact_id` is the tagged ID of the artifact the file was exported from. `claude_artifact_version_id` is the version of the artifact served to the member when they sent it. `mime_type` is the MIME type of the exported file, for example `text/html`. `size_bytes` is a number giving the exported file's size in bytes.